Claude for Small Business, Anthropic's set of connectors and ready-to-run workflows for small business owners, has seven original partners that have continued with the product. They are Intuit QuickBooks, PayPal, HubSpot, Canva, Docusign, Google Workspace and Microsoft 365. Anthropic thanked these partners by name when it announced a release with new workflows and 27 new integrations.